**What's the biggest request I can send to the Messages API these days? I remember hitting a wall around 32 MB.**

Your memory matches the old limit. Anthropic raised the request size limit for the Messages API on the native Claude API from 32 MB to 128 MB. The same increase covers the Token Counting API, so both accept requests of up to 128 MB when you call them on the native Claude API. If you reach Claude through another platform, that platform kept its original limit, and the 128 MB figure doesn't apply there.